**Ahrefs plugin for Claude**

Ahrefs is a plugin listed in the Claude marketplace on claude.com, where its short description reads "SEO & AI search analytics" (SEO stands for search engine optimization). Its listing names four main activities that users can carry out from within Claude: researching keywords, analyzing backlinks, tracking rankings and monitoring brand visibility. The stated coverage spans both traditional search and AI platforms.